Setup has just passed on a Claude Enterprise MCP tunnel installed with the Setup token option, and one credential is now pure exposure. The running stack works without it, yet anyone holding it keeps the power to change which certificate authorities (CAs) the tunnel has, adding one or revoking one, until revocation or expiry. That credential is the setup token. Have an Owner revoke it right away in claude.ai, under **Setup tokens** on the tunnel's page.